Projects often go by codenames or informal labels, such as the invented examples "Phoenix" and "the migration," and Claude is instructed to capture those names when a user asks it to remember a project. The project's own file at `memory/projects/{name}.md` is created or updated, and an entry in the Active Projects list of the working-memory file CLAUDE.md is added only if the project is current. This procedure is part of the memory-management skill in Anthropic's productivity plugin (GitHub repository anthropics/knowledge-work-plugins).